Ten minutes after launching an overnight job, an engineer at a bike-share operator spots a mistake: the prompt asks Claude to summarize last month's repair notes, but the script loaded last year's file. Thousands of requests are queued and she wants them stopped.

The job went through the Message Batches API, which processes Messages API requests asynchronously, so it can be canceled by its ID. In the Anthropic Python SDK she passes the ID of the batch object returned at creation to `client.messages.batches.cancel`:

```python
cancelled = client.messages.batches.cancel(message_batch.id)
print(f"Status: {cancelled.processing_status}")  # "canceling"
```

The call returns a batch object whose `processing_status` reads `"canceling"`, spelled with one l. That value differs from `"canceled"`, which is a `result.result.type` that an individual request can carry when batch results are read.